**One sign-in for a plugin's connector**

Signing in once and having that cover every chat, task and scheduled task was how a plugin's own connector worked in Cowork and Chat as of 2026-11-05 in third-party Claude Desktop deployments. People installing plugins from outside their organization also met a prompt: adding, uploading or turning on such a plugin asked for confirmation first. Both the connector sign-in and the confirmation came in v4.23118.0.